# Feasibility review of a multi-agent dashboard on Claude Managed Agents

A product manager listed four wishes for a dashboard. An engineer checked each against event deltas, the beta Managed Agents feature (`managed-agents-2026-04-01` header) that previews events during generation.

**"Show the answer as it is typed."** Feasible. Previewing `agent.message` yields an `event_start` followed by `event_delta` events with text fragments.

**"Show the agent's thinking as it streams."** Only an indicator is feasible. Previewing `agent.thinking` yields an `event_start` and no deltas, and the buffered `agent.thinking` event contains no thinking content either. Requesting both types means repeating the query parameter on the connection being read:

```text
GET /v1/sessions/{session_id}/events/stream?event_deltas[]=agent.message&event_deltas[]=agent.thinking
```

When testing from a shell, quote that URL or write `%5B%5D` for the brackets, as `[]` is a glob pattern.

**"Give each subagent a live panel."** Feasible. A subagent's previews are delivered on its own thread stream, `GET /v1/sessions/{session_id}/threads/{thread_id}/stream`. Opt-in is per connection, so every panel's stream carries `event_deltas[]` itself.

**"Let us switch models."** Feasible among the supported models:

- `claude-haiku-4-5-20251001`, `claude-haiku-5-5`
- `claude-sonnet-4-6`, `claude-sonnet-5`, `claude-sonnet-5-5`, `claude-sonnet-5-6`
- `claude-opus-4-5-20251101`, `claude-opus-4-6`, `claude-opus-4-7`, `claude-opus-4-8`, `claude-opus-5`, `claude-opus-5-5`, `claude-opus-5-6`
- `claude-mythos-preview`, `claude-mythos-5`, `claude-mythos-5-1`, `claude-mythos-5-2`
- `claude-fable-5`, `claude-fable-5-1`, `claude-fable-5-2`